# How to rebuild a chronology with the litigation-legal /chronology skill

The litigation-legal plugin, in Anthropic's GitHub repository anthropics/claude-for-legal, includes a /chronology skill that extracts dated events from a matter's documents and writes them to a timeline file:

```
~/.claude/plugins/config/claude-for-legal/litigation-legal/matters/[slug]/chronology.md
```

When that file already exists, the skill tells Claude to build incrementally, in these steps.

1. **Read the prior version** of `chronology.md`.
2. **Build a new chronology** from the current sources.
3. **Diff the two versions.** The comparison has three categories:
   - new events, meaning those that appeared since the last build;
   - modified entries, meaning existing events that gained new sources;
   - removed entries, which the skill calls rare and for which Claude is to note why.
4. **Number the result.** The prior version number is preserved, and the new version is written as `v[N+1]`.
5. **Output a summary** of what changed.

## Reading the rebuilt file

A higher version number does not mean that the timeline is finished. The skill lists guaranteeing completeness among the things it does not do, and gives the reason: "A chronology is only as good as the sources." Its own illustration is an eDiscovery production, the delivery of electronic documents in discovery, that is still ongoing. If only 20% of that production has landed, the chronology reflects only that portion. The instruction to Claude in this situation is short: "Name the limitation."